The overnight file from the maintenance system never arrived, and an IT administrator at the plant wants to be sure that readers of the morning page notice before they trust the numbers.

On the dashboard built by the morning-plant-pulse skill in Anthropic's Claude for Manufacturing plugin, the freshness banner carries this warning, and it is never a footnote. It sits directly under any safety block on the Today panel, and it comes first when no safety block exists. A missing or stale export takes the banner's first row, marked with a `--critical` or `--warn` pill.

When a day is stored with `data_complete: false`, the banner states this in one sentence, for example: *"Downtime export did not land. Availability, OEE and downtime are not computed for Aug 31."*